Amara, a technical writer who edits docs in a Git repository, is looking at Claude's cloud work in her browser and wants to move it into her terminal. She would rather not piece the command together and risk mistyping a long ID.

Claude Code can hand her the command for teleporting, which means pulling a cloud session into a local terminal. At claude.ai/code, she opens the session menu, selects **Open in > Terminal (copy command)**, and pastes the result into her terminal.

Alternatively, she can type `/teleport` inside the cloud session itself. It gives her the command for that session in this form:

```bash
claude --teleport <session-id>
```

She needs to run that command from a checkout of the session's repository.